**Six memory tool commands**

`view`, `create`, `str_replace`, `insert`, `delete` and `rename` are the commands supported by the Claude API memory tool, the client-side tool that lets Claude keep information across conversations. All six operate on files in a `/memories` directory. Because the tool is client-side, the developer's implementation controls the storage behind that directory and handles each command that Claude issues. The exact spellings matter when writing a handler: the replacement command is `str_replace`, with an underscore.